**How Claude Desktop runs an `sshHostCommands` program**

An `sshHostCommands` entry names a program that Claude Desktop runs on the user's computer to create a remote machine for SSH sessions. Desktop starts that program without a terminal and without input, and it stops the program after 10 minutes. If the program needs users to sign in, have them complete the sign-in from a terminal before they select the entry in Desktop.